A graduate student named Tomás wrote a small server that searches his lab's sample records, and it runs on his laptop. His own test scripts pass, but he has never seen Claude itself talk to the server.

Anthropic's `build-mcp-server` skill, from the `mcp-server-dev` plugin, makes this the first thing to do once a Model Context Protocol (MCP) server runs: test it against real Claude. The method is to add the server URL as a custom connector at Settings → Connectors. Because Tomás's server is local, the skill's instruction for his case is to use a Cloudflare tunnel.

The skill points to https://claude.com/docs/connectors/building/testing for the testing details. Only after this step does its list move on to the pre-submission checklist and to submitting the server to the Anthropic Directory.